For a wedding-planning service, a developer began writing separate wrapper functions so an agent could manage vendor tasks in Asana and track website fixes in GitHub. She also wondered how to tell the agent which login belongs to which service. Claude Managed Agents covers the first need with MCP (Model Context Protocol) servers, which expose standardized third-party capabilities such as Asana, GitHub and Linear. The agent declares each server by URL.

The second question is settled by that same URL. Credentials are stored in a vault, Anthropic's managed credential store, and every MCP credential in it is tied to one MCP server URL. Anthropic matches credentials to servers by URL, so the Asana token goes to the Asana server and the GitHub token goes to the GitHub server. She stores one credential for each server URL and attaches the vault with `vault_ids` at session creation.